**Ending a Code Review subscription on a pull request**

Suppose a pull request was subscribed to Claude Code's Code Review with `@claude review always`, and the subscription is no longer wanted. The 2.1.307 release of October 21, 2026 introduced a way to cancel it that triggers no fresh review along the way. The command is written as follows, and `@claude review off` or `@claude review pause` do the same thing:

```
@claude review stop
```